Kenji runs Claude Code from scripts with a custom `--system-prompt`. Most of the prompt is a long, fixed set of house rules, and only the last few lines vary from run to run. He wants the fixed part to benefit from prompt caching.

A boundary line in the prompt handles this. Claude Code 2.1.275 (September 17, 2026) improved prompt caching for a `--system-prompt` containing a `__SYSTEM_PROMPT_DYNAMIC_BOUNDARY__` line: the text above that line became cached globally, matching what the SDK's array form of the system prompt already did.

Kenji arranges his prompt with the stable rules first and the changing details after the marker:

```
You review pull requests. Follow the house rules below.
(long, unchanging rules)
__SYSTEM_PROMPT_DYNAMIC_BOUNDARY__
Today's target: the billing service.
```

The global caching applies to the text placed above the line.